**Q: Can one team's Claude Code skill be limited to its own directory in a monorepo?**

It can. Skills are specialized workflows and domain knowledge that Claude Code loads on demand, and Anthropic's May 14, 2026 article on large codebases says they can also be scoped to specific paths. A path-scoped skill activates only in the relevant part of the codebase. Anthropic's example is a team that owns a payments service: the team can bind its deployment skill to that service's directory, and the skill then never auto-loads when someone is working elsewhere in the monorepo.